A company's acquisition closed on Friday. On Monday its general counsel realizes that the deal team has moved on, and nobody has a list of the legal work still owed. She wants one place that shows what is done, due, blocked and waiting on a decision.

Anthropic's claude-for-legal repository includes a corporate-legal plugin whose integration-management skill is a post-closing M&A integration tracker. Its first mode sets the tracker up:

```
/corporate-legal:integration-management --init [--deal [code]]
```

The optional `--deal` flag takes the deal's code name. Initialization runs in three steps. The skill has Claude load the deal context, read whatever deal documents the counsel can share, and then build a workplan divided into Day 1, Day 30, Day 90 and Day 180 phases. Like every output of the plugin, the result is a draft for attorney review.